**What state does the Zoom plugin's `RecordingControls` React example track, and where do the starting values come from?**

`RecordingControls`, the example in the Zoom plugin's cloud recording guide for the Zoom Video SDK for Web, holds three pieces of state. `status` begins as `RecordingStatus.Stopped`, while `canRecord` and `showConsent` both begin as `false`. The component obtains the recording client, the object that controls cloud recording, from `client.getRecordingClient()`. Inside `useEffect`, it then fills in the initial values for the status and for `canRecord` by asking that client:

```typescript
const [status, setStatus] = useState<RecordingStatus>(RecordingStatus.Stopped);
const [canRecord, setCanRecord] = useState(false);
const [showConsent, setShowConsent] = useState(false);

const recordingClient = client.getRecordingClient();

// inside useEffect
setStatus(recordingClient.getCloudRecordingStatus());
setCanRecord(recordingClient.canStartRecording());
```